**Managing custom emojis in Zoom Team Chat**

To add a custom emoji through Zoom's API, send a POST to `https://api.zoom.us/v2/chat/emoji/files`; the operation ID is `addACustomEmoji`. Existing custom emojis are listed by GET `/chat/emoji` (`listCustomEmojis`), and one is removed by DELETE `/chat/emoji/{fileId}` (`DeleteCustomEmoji`, with a capital D). These three calls make up the whole Chat Emoji tag of the Zoom Team Chat API, according to the `team-chat.md` endpoint inventory of the Zoom plugin for Claude in the anthropics/knowledge-work-plugins repository.